Ken, a freelance backend developer on Ubuntu, knows the operating system's security layer is blocking bubblewrap and leaving Claude's commands unconfined. He needs the exact file to write.

For Bash sandboxing in Claude Code, which restricts Claude's shell commands, this terminal command creates an AppArmor profile allowing user namespaces for `/usr/bin/bwrap`:

```bash
sudo tee /etc/apparmor.d/bwrap > /dev/null <<'EOF'
abi <abi/4.0>,
include <tunables/global>

profile bwrap /usr/bin/bwrap flags=(unconfined) {
  userns,
  include if exists <local/bwrap>
}
EOF
```

If `/etc/apparmor.d/bwrap-userns-restrict` exists, Ken disables that profile too. He then loads his own with `sudo systemctl reload apparmor` and restarts Claude Code. The step should be skipped when managed settings point `sandbox.bwrapPath` somewhere other than `/usr/bin/bwrap`. Until the profile is removed, programs besides Claude Code can also use bubblewrap to bypass Ubuntu's restriction on user namespaces.